**Give me the full checklist for an upload into `transcripts/` to be allowed in a customer-held EFS bucket.**

`TranscriptsWritesNamingTheKey`, in the transcripts role's policy for Enterprise Frontier Safeguards (EFS) on Claude Platform, allows `s3:PutObject` on `transcripts/*` under four conditions:

```hcl
Condition = {
  StringEquals = {
    "aws:SourceIdentity"                             = "anthropic-efs-transcripts"
    "s3:x-amz-server-side-encryption"                = "aws:kms"
    "s3:x-amz-server-side-encryption-aws-kms-key-id" = aws_kms_key.retention.arn
  }
  Null = { "s3:if-none-match" = "false" }
}
```

The session's source identity must be `anthropic-efs-transcripts`. The request must ask for SSE-KMS and name the bucket's key by its full ARN. It must also carry `If-None-Match`, which makes S3 refuse a write onto a name that is taken. This block is from the review-only Amazon S3 Terraform copy; the customer runs only the **Connect storage** dialog box's file.